**Q: I'm new to this and just cloned Anthropic's Long-Horizon Coding Agent Demo. What are the very first steps to get it onto AWS?**

Begin with a local config file. In anthropics/riv2025-long-horizon-coding-agent-demo, you copy the example file, fill in four values, and then deploy the infrastructure:

```bash
cp Makefile.local.example Makefile.local
# Edit Makefile.local: set AWS_PROFILE, AWS_REGION, VPC_ID, GITHUB_REPO

make deploy-infra
```

The four settings in `Makefile.local` are AWS_PROFILE, AWS_REGION, VPC_ID and GITHUB_REPO. Running `make deploy-infra` then deploys the demo's CDK infrastructure, which consists of ECR, S3 buckets, CloudFront and IAM roles. Building and pushing the Docker image is the next step after that. The repository is archived and its code is offered as-is for reference.